**Anthropic's Pricing page for Claude models**

The Pricing page, at platform.claude.com/docs/en/about-claude/pricing, lists current per-token pricing for every Claude model. Claude models are priced per token, and this page is where a developer on Claude Platform checks the present rates. A single figure should not be assumed to hold across the family: the price of a prompt cache read, for example, differs by model.